**Where are the audit log types for Anthropic managed Claude on Google Cloud?**

Audit log types sit alongside permissions and roles, so a developer who wants them should look in the access-control reference. Take someone whose code uses the `AnthropicGoogleCloud` SDK client, a sign that the project is on Claude Models on Google Cloud (Anthropic managed). To learn which audit log types that offering has, this person opens "IAM permissions for Claude Models on Google Cloud (Anthropic managed)", found at https://platform.claude.com/docs/en/api/claude-models-on-google-cloud-anthropic-managed-iam-permissions.